`/math-proof:siege`, a skill of the math-proof plugin for Claude Code, stops when its argument can only be a file path and no such file exists. An argument counts as path-only if it is a single line ending in .md, .txt or .tex, or a single token with no spaces, once quotes are removed, that contains "/" or "\". The skill tells Claude to report in one sentence the absolute path it looked for and to say the problem can instead be given in full as text after the command.